A bootcamp student, Amara, entered two follow-up instructions while Claude Code was working, then spotted a wrong file name in the first. Her plan is to add a third message apologizing for the typo.

Claude Code lets her take queued entries back. Pressing `Up` from the first line of the input box removes the queued messages and commands from the queue and puts them in the input box, one per line, ahead of any text she had typed. She fixes the file name and presses `Enter`, which queues the text again as one entry, so her two instructions become a single message. Clearing the input box drops the text altogether.

Queued `!` shell commands are the exception. They come back only when the input box is empty and nothing else is queued.